**Q: Claude Desktop `deploymentMode`: what do `1p` and `any` do?**

With `1p` in the managed source (an MDM profile or registry policy, for example), the app always runs as standard Claude Desktop, the mode in which users sign in to claude.ai. It ignores inference provider and bootstrap keys, so those keys won't put the device on third-party inference (3P).

`any` is the same as leaving `deploymentMode` unset, so the value itself doesn't restrict the device to one mode. Where users can switch between standard Claude Desktop and Claude Desktop on 3P, the two modes share some data on the device. The `deploymentMode` key requires Claude Desktop 4.16336.0 or later.